**Q: I was told every Claude Sonnet 5.6 migration means rewriting forced tool calls. I'm on Claude Sonnet 5.5 and can't find that step. Did I overlook it?**

No, it isn't on your list. Claude Sonnet 5.5 is the only starting model whose Messages API checklist has no step to replace forced tool use with `auto` and strict tools. That step appears for Claude Sonnet 5, Claude Sonnet 4.6, Claude Sonnet 4.5, Claude Sonnet 4, Claude Haiku 5.5, and Claude Haiku 4.5.

Your list does have one item that no other starting model has: move heavy traffic gradually on the Claude API. If your Claude Sonnet 5.5 workload is high volume and runs there, plan the switch to `claude-sonnet-5-6` as a gradual move instead of a single cutover.